Three straight weeks above a named cost-per-lead level is the test for deciding that an ad account's results have truly changed, as opposed to one expensive week. The owner hears the level in advance, so both sides know when action will follow. The worked example uses USD 70, which is a sample threshold for that one account and not a general rule. This approach is modeled as the good response in the ad-manager skill, one of the skills in Anthropic's Small Business plugin.